**Do Claude Code plugins update themselves, or do I have to reinstall them when the author ships a fix?**

They can update themselves, and the deciding factor is the marketplace the plugin came from. A marketplace is the catalog you install plugins from, and each one has its own auto-update setting. When that setting is on, Claude Code refreshes the marketplace after a session starts and then updates the on-disk copies of the plugins you installed from it, with no reinstall needed. When the marketplace has auto-update off, its plugins don't update automatically. Keep in mind that the update changes the files on disk: a session that is already running needs `/reload-plugins` to load the new versions, or they load by your next start of Claude Code.